**Q: Our identity provider hands out certificates, not client secrets. I heard the Claude apps gateway can cope with that now. True?**

True, as of Claude Code 2.1.284. The release added certificate client authentication, identified as `private_key_jwt`, between the Claude apps gateway and its identity provider. It was added for your situation: identity providers that issue certificate credentials instead of client secrets. The feature concerns the link between the gateway and the identity provider, meaning how the gateway authenticates as a client of that provider. When you look for the capability in the Claude Code changelog, it appears under version 2.1.284 with the name `private_key_jwt`.